Luca is a business analyst at a firm that sells warehouse software. Customers send suggestions through several intake sites, each set up in its own way, and he asks whether Claude can look up how those sites are organized: their forms, their groupings and the client companies involved.

In Craft.io, the product management platform his firm uses, these are feedback portals. The Craft.io MCP (Model Context Protocol) server, listed in the Claude marketplace, has tools for them that include:

```
list_feedback_portals
get_portal_categories
get_portal_companies
get_portal_custom_fields
get_portal_forms
get_portal_importances
```

One name begins with `list` and refers to the portals themselves. The other five begin with `get_portal_` and name a portal's categories, companies, custom fields, forms and importances. Luca's three interests line up with `get_portal_forms`, `get_portal_categories` and `get_portal_companies`.